**Glossary: five terms from eval hill-climbing**

These terms come up when `/claude-api hillclimb` improves a Claude-powered app by changing it, re-running a fixed eval and comparing scores round by round. A *pass* is one run of the whole eval, and the *baseline* is the starting version.

**Canary.** One case run ahead of a pass that will be expensive or unattended. Its errors and latency are compared with the baseline's profile. If the canary looks degraded, the round is held and the full pass is not spent.

**Config-surface lever.** A setting validated server-side at create or call time, such as a model parameter, a tool config or `effort`. Prompt content is not one. When a round changes such a lever, a *premise probe* runs a single case first to confirm that the setting is accepted and, where the response exposes it, echoed back.

**De-fluff pass.** An edit of the proposed change before it is applied. It removes platitudes, restatements of default behavior and advice with no operational content, such as "be careful" or "think step by step". It is repeated in every round, because filler accumulates one reasonable-sounding sentence at a time.

**Gate.** A check before a round's full pass. There are three: the premise probe, the printout of the runner's resolved scope and the canary. Each costs at most one case, whereas the pass it protects costs all of them.

**Void round.** A round whose error profile differs grossly from the baseline's. It is rerun and is not treated as a comparable data point. The evidence is in `errors.jsonl`, which records the round's retries, timeouts and served-model mismatches.